The city marathon is over, and the organizers' volunteer-roster server will be retired. Their developer asks whether it is time to take down the link that let staff reach it from Claude, although the course-logistics server still uses that link for next year's planning.

It isn't time yet. The link is an MCP tunnel in Claude Enterprise, deployed with Docker Compose on a Linux host, and each MCP server has its own custom connector whose URL includes the tunnel domain. Cleanup for this deployment means removing the tunnel, and that step is only for when the tunnel isn't needed anymore.

While the course-logistics connector is in use, the developer leaves the tunnel in place. Once neither server has to be reachable from claude.ai through it, she removes the tunnel.